**Forbidden because of the sender's address**

A `403` from the beta project tags endpoints isn't always about the Admin API key's scope. If the organization has an IP allowlist and the call originates from an address outside it, the Claude Admin API rejects the call. Run it again from an address that the allowlist permits. You can recognize this case by its error code, `ip_not_in_allowed_range`.